The alts-brief skill in Anthropic's Claude for Financial Advisors plugin has a defined path for the case where no portfolio platform is available. If the reads (data pulls) sent to Orion Connect, Addepar and Envestnet all return `NOT CONNECTED`, Claude is told to say so and to offer the advisor a manual fallback: paste the figures, upload them, or skip. It then continues to the brief, marking the liquid-book and IPS (investment policy statement) figures "— pending [source]".